**Q: If I send Claude three angles of my product and ask for a QuickDesign image edit, what is it supposed to do before it writes anything?**

The QuickDesign skill tells Claude to check what you uploaded before drafting the prompt. If you sent 3 product angles, it should use 3 product angles, each passed with its own `--reference-image` flag. Running a single-image edit when several product photos were supplied is listed as a common mistake, and the skill calls it a regression. The reasoning is that details left to prose have to be imagined by nano-banana-2, which almost always invents details that don't match your product. Each angle, such as front, top or insole detail, carries information that the others don't.